**An integration limited to two request methods**

Before designing automation for Claude Tag (Claude working as a teammate in Slack), a developer should find out which HTTP methods the organization can send. For some Claude Enterprise organizations the answer is just two: `GET` and `DELETE`. The reason is the organization's restricted compliance configuration, for example zero data retention. Under that kind of configuration, the beta Claude Tag API takes no request that uses any other method.